Inference hooks operate server-side. For a Claude Enterprise organization, Anthropic's servers request an allow or deny verdict from the organization's AI security server after the client has sent the request and before the model runs. Two things follow from that position. User devices need no installation or deployment, and each governed request is handled uniformly across all Claude products in the organization.